`sandbox.network.allowLocalBinding` and `sandbox.network.allowMachLookup` are Claude Code sandbox settings for macOS. `allowLocalBinding` lets sandboxed Bash commands listen on network ports and connect to localhost. `allowMachLookup` lets sandboxed tools such as the iOS Simulator or Playwright reach their XPC services. Both keys can go in any settings file, which covers `~/.claude/settings.json`, `.claude/settings.json`, `.claude/settings.local.json` and the managed settings an organization deploys.